**My requests to Claude on Amazon Bedrock have a long document plus a short instruction that changes every time. Which part gets cached if I drop a cache point in the middle?**

Only the part ahead of it. A cache point is the `{"cachePoint": {"type": "default"}}` part that marks the boundary for prompt caching: Claude caches its work on everything before the marker and stores nothing for what follows. Content after the marker is processed on each request.

So put the stable document first and the changing instruction last, as in this Python message:

```python
user_message = {
  "role": "user",
  "content": [
    {"text": "Summarize this long text: ..."},
    {"cachePoint": {"type": "default"}},
    {"text": "Focus on ..."}
  ]
}
```

The "Focus on" text can vary freely, while the text above the marker must stay identical for the cache to be read.